**Reviewing a PR that borrows the webhook check from the Zoom plugin's Scribe batch example. As I remember it, the example avoids a plain `===` for the signature match. Correct?**

Correct. The `verifyZoomWebhook` function in the Scribe batch example of the partner-built Zoom plugin for Claude (anthropics/knowledge-work-plugins) uses `crypto.timingSafeEqual` from the `crypto` module. It wraps the received `signature` and the computed `expected` value in `Buffer.from`, compares them, and returns the result directly:

```js
import crypto from 'crypto';

function verifyZoomWebhook(rawBody, timestamp, signature, secret) {
  const message = `v0:${timestamp}:${rawBody}`;
  const expected = `sha256=${crypto.createHmac('sha256', secret).update(message).digest('hex')}`;
  return crypto.timingSafeEqual(Buffer.from(signature), Buffer.from(expected));
}
```

A version with `===` departs from the pattern that the plugin shows.